**Why a user in two groups doesn't see both groups' models**

Consider a user covered by two group policies, each with its own list of Claude models. The user's picker follows only the list from the policy that ranks higher, with no merging of the two. If that higher policy sets no model list, the list comes from the next policy in rank order that does set one. This is the behavior of Claude Desktop on a cloud provider, also called Claude Desktop on 3P.